Hiring a bookkeeper, a print shop owner worries that a famous university or a sleek layout will sway the ranking. She asks how Claude keeps those things out. The hiring-screener skill in Anthropic's small-business plugin gives Claude three steps. First, strip names, schools and formatting before scoring. Second, compare the described work against the criteria. Third, bring identity back only once the ranking is done.

The procedure guards against what the skill calls the prestige proxy, which is letting signals of status stand in for ability. According to the skill, school name, resume polish and job-title inflation track money and schooling far more than competence in the work. The order matters, since identity returns after the ranking is finished and not while the scores are being set.